**Our PMs each write metric readouts in a different format, and comparing them is a pain. I've tuned /metrics-review for myself in Claude Cowork. Can that help the others?**

Share it with them. Once customized, your `/metrics-review` skill, originally from the Product Management plugin for Claude Cowork, carries three things: your metric definitions, your segment order (for example plan, then platform, then signup source), and your narrative format. When teammates use the shared skill, any PM can answer "why did this move" in your structure. The weekly readout then stays consistent no matter whose number is being explained.